An open question, in the guideline template of Tribe AI's Brand Voice plugin for Claude Cowork, is a titled entry with three fields. "What was found" describes the ambiguity, "Agent recommendation" gives a suggested resolution, and "Need from you" names the specific decision the team has to make.

```
1. **[Question Title]**
   - What was found: [description of ambiguity]
   - Agent recommendation: [suggested resolution]
   - Need from you: [specific decision]
```

The recommendation is mandatory. The usage notes say: "Every open question must include an agent recommendation".